**`inferenceBedrockProfile`**

`inferenceBedrockProfile` selects the named profile approach in Claude Desktop on 3P with Amazon Bedrock: the app authenticates with a profile defined in the AWS config file. It fits developers who already use the AWS CLI, and it provides per-user identity in CloudTrail. Every device needs AWS CLI v2 and a pushed `~/.aws/config`, a file that IT can distribute directly. When the session expires, the app runs this command for the user:

```
aws sso login
```